**Does moving from direct calls to a managed agent narrow the model choice?**

For controlling token spend on the Claude API, it does not: the 19 models that accept effort through the Messages API accept it in Managed Agents too. Seven are Opus releases (4.5, 4.6, 4.7, 4.8, 5, 5.5, 5.6), four are Sonnet (4.6, 5, 5.5, 5.6), four are Mythos (Preview, 5, 5.1, 5.2), three are Fable (5, 5.1, 5.2), and one is Claude Haiku 5.5. For each of them, in both APIs, the effort parameter is marked Available.